A knitting-pattern shop has Claude answer questions about pattern PDFs. Its developer uploads each PDF once, reuses it, and assumes that uploads disappear after a conversation ends.

They do not. Files uploaded to the Claude Files API (`/v1/files`) are retained until they are explicitly deleted or reach their configured expiration. The developer should therefore delete retired patterns or configure an expiration for them. The Files API is eligible for neither zero data retention (Legacy ZDR or the beta EFS ZDR) nor HIPAA readiness.

Reading PDFs is a separate feature. PDF support on `/v1/messages` is eligible for both arrangements, with one condition: HIPAA eligibility applies to PDFs sent inline through the Messages API, not through the Files API. An organization that wants its PDFs to stay within either arrangement sends them inline in the request.